**Worked example: reading rows of calculations.csv**

Phase 6 of earnings-preview-single, an earnings preview skill in the S&P Global plugin from Anthropic's financial-services repository, finishes by writing all derived values to `/tmp/earnings-preview/calculations.csv`. The skill treats that file as the single source of truth for the report's numbers. Its columns are ticker, metric, value, formula and components, as these sample rows show:

```
ticker,metric,value,formula,components
D,gross_margin_Q3_2025,32.5%,gross_profit/revenue,"gross_profit=1238100000,revenue=3810000000"
D,revenue_yoy_Q3_2025,+9.3%,(Q3_2025-Q3_2024)/Q3_2024,"Q3_2025=3810000000,Q3_2024=3486000000"
D,ltm_pe,24.2x,price/ltm_eps,"price=65.46,ltm_eps=2.70,quarters=Q4_2024+Q1_2025+Q2_2025+Q3_2025"
D,yoy_return,+17.6%,(end-start)/start,"end=65.46,start=55.67,base_date=2025-02-19"
DUK,yoy_return,+13.0%,(end-start)/start,"end=126.32,start=111.79,base_date=2025-02-19"
```

The first row divides gross_profit by revenue for one quarter, and operating margin works the same way with operating_income on top. The second subtracts year-ago quarter revenue from current quarter revenue and divides by the year-ago figure.

Row three is the last-twelve-months (LTM) price-to-earnings ratio: the latest price, 65.46, over the sum of the most recent 4 quarterly earnings per share (EPS) values, 2.70. Claude is told to check `peer-eps.csv` to see which 4 quarters exist for each ticker.

The forward counterpart, next-twelve-months (NTM) P/E, divides the latest price by the total of the next 4 quarterly consensus mean EPS estimates in `consensus-eps.csv`. In the skill's sample for D, estimates of 0.88, 0.72, 0.91 and 1.05 add up to an NTM EPS of 3.56. The report's appendix notes which 4 quarters were summed, and a peer with fewer than 4 forward quarters gets "n/a".

Both return rows share the base date 2025-02-19. YTD, 1-year, 30-day and 90-day returns are computed from the first date common to all tickers in `prices.csv`.